**Do bullet points go in `data` as one joined string, like in a plain text document for Claude citations, if I want each bullet kept separate?**

No. The `data` field belongs to the plain text source, which the Claude API chunks into sentences. To keep your own divisions, send a custom content document: set `source.type` to `"content"` and put a list of content blocks in `source.content`, one text block per bullet.

```json
{
  "type": "document",
  "source": {
    "type": "content",
    "content": [
      {"type": "text", "text": "First chunk"},
      {"type": "text", "text": "Second chunk"}
    ]
  },
  "citations": {"enabled": true}
}
```

The word appears twice: `"content"` is the value of `type`, and `content` is also the field that holds the list. Each text block in that list becomes one citable chunk.